Before approving a budget, a finance partner at a retailer wants to know whether shipping app features faster with AI has come with any reported measure of quality. Anthropic's December 17, 2026 article about T-Mobile gave figures on both. They concern NexCode, T-Mobile's in-house AI development platform, where engineers use Claude to write, test and review code. Since rolling it out, the article said, T-Mobile had doubled the speed at which it delivers new features in T-Life, the app customers use to manage their wireless service and access benefits. NexCode also helped the company double its app software release cadence. On quality, 70% of critical issues were caught at the first level of review, before customers saw them. These numbers describe T-Mobile's own platform, as reported by Anthropic.